**Shell writes through repo-committed symlinks**

A shell write through a repo-committed symlink got different handling in Claude Code 2.1.287, released October 1, 2026. When such a write would land on a sensitive file or outside the working tree, Claude Code began naming where it lands and waiting for a person. The change also covered command lines that have a `~` target.